To drive a long server-tool task to completion on the Claude Messages API without sending unlimited requests, resend the conversation up to a fixed number of times and carry the container ID forward so files survive. The condition tested on each pass is the stop reason `pause_turn`, returned when the server-side loop reaches its iteration limit. After five passes, this Python function hands back the latest response even if it is still paused. It does not apply to Resumable Messages (beta), which continue by token.

```python
def run_until_unpaused(client, messages, tools, max_requests=5):
    container_id = None
    for _ in range(max_requests):
        response = client.messages.create(
            model="claude-opus-5-6", max_tokens=4096,
            messages=messages, tools=tools, container=container_id,
        )
        if response.stop_reason != "pause_turn":
            return response
        messages.append({"role": "assistant", "content": response.content})
        if response.container:
            container_id = response.container.id
    return response
```